The `type` field under `connection_status` is what an app reads in the `GET /v1/user_profiles/{id}` response to learn a customer's link state in Claude Platform OAuth linked billing (beta). It describes the user profile's connection to the app whose client ID was sent in `oauth_app_id`, and its value is `connected`, `disconnected` or `not_connected`. A value of `connected` carries no promise that a request bills the customer. The app still has to handle the `403` codes and the two `402` billing errors on every request that bills a customer.